**User OAuth for Zoom SaaS apps**

User OAuth is the Zoom flow in which users authorize an app, using the `authorization_code` grant type. The `zoom-oauth` skill, part of the partner-built Zoom plugin in Anthropic's knowledge-work-plugins repository, recommends it for building a SaaS app that serves other Zoom users. Its production pattern, `examples/user-oauth-mysql.md`, uses MySQL storage with encryption. The skill pairs that with `examples/token-refresh.md`, which provides middleware for refreshing tokens automatically.